**What fields do I get back for each agent from the `anthropic_beta_agents` data source?**

Every entry in the `items` list of this data source, part of the Anthropic Terraform provider (public beta), has fifteen read-only attributes: `id`, `name`, `description`, `system`, `model`, `tools`, `skills`, `mcp_servers`, `multiagent`, `execution_identity`, `metadata`, `version`, `archived_at`, `created_at` and `updated_at`. Of these, `metadata` is a Map of String, `version` is a Number, and `created_at` and `updated_at` are timestamps in RFC 3339 format. `tools`, `skills` and `mcp_servers` are attributes lists, while `model`, `multiagent` and `execution_identity` are nested attribute objects.

```hcl
data "anthropic_beta_agents" "all" {}

output "last_updated" {
  value = { for a in data.anthropic_beta_agents.all.items : a.id => a.updated_at }
}
```